For legal research or litigation work that calls for US case law, statutes, regulations and agency guidance inside Claude, the Claude marketplace lists a plugin that supplies that connection. One condition applies before it can be used: the user must have a Midpage account. The plugin that links Claude to this body of US law is named Midpage Legal Research.